Not everyone learns prompting best by reading a reference page. People who prefer to learn interactively can start with a tutorial instead, and Anthropic offers a choice of format. Someone who wants plenty of examples on the fundamentals can take the GitHub prompting tutorial, bearing in mind that it dates from Claude 3 models and yields to "Prompting best practices" in any disagreement. Someone who wants a lighter-weight version in an interactive spreadsheet can take the Google Sheets prompting tutorial.